One piece of connection code can serve Zoom meetings, webinars and Video SDK sessions, because the identifier is chosen with a fallback and always sent under the key `meeting_uuid`:

```javascript
const idValue = payload.meeting_uuid || payload.session_id;
```

A Video SDK `session_id` thus travels in the `meeting_uuid` field. The client sends it over a WebSocket opened to the webhook's `server_urls`, together with `rtms_stream_id`, `signature`, `media_type`, `protocol_version: 1` and `msg_type: 1`. That message is the RTMS signaling handshake, as documented in the partner-built Zoom plugin for Claude.